A plugin stored in a different repository from the marketplace that lists it became installable automatically on 2026-12-08, with Claude Desktop v18.57950.1 in third-party (3P) deployments. The other repository had to be on the marketplace's own host, github.com, gitlab.com or bitbucket.org. Where the marketplace was pinned or of the `url` kind, the plugin also needed a full commit SHA in its `sha` field. The rule applied to automatic entries in `allowedPluginMarketplaces`.